Priya, a graduate student in economics, wants a browser research assistant for her literature scans. She clones the Chat SDK × Claude Managed Agents quickstart (`managed-agents/chat-sdk` in anthropics/claude-quickstarts), and every request fails with a generic `404 not found`, beginning with the very first.

Her code is not at fault. The Anthropic SDK sends the `managed-agents-2026-04-01` beta header on every call, and this pattern of failure most likely means her org has no Managed Agents access at all. The fix is to use an org that has it.

A different error has a different cause. `400 Invalid agent ID` means `.env` still holds the `agent_...` placeholder. In that case she re-pastes the value that `npm run setup` printed, which is the `CLAUDE_AGENT_ID` for the agent the demo talks to.